Priya writes grant proposals for a small museum and pastes the same paragraph about tone into every Claude Code prompt. A custom output style replaces that habit. An output style is a Markdown file of instructions that sets Claude's role, tone, and response format for every response in a session.

Its settings go in YAML frontmatter between `---` markers at the top of the file, and the instructions follow:

```markdown
---
name: Grant writer
description: Formal prose for funding proposals
---

Write in a formal, warm voice for foundation reviewers.
```

Four fields exist: `name`, `description`, `keep-coding-instructions`, and `force-for-plugin`, the last for plugin output styles only. None is required, so Priya fills in only the two she needs. Field names are lowercase words joined by hyphens. She saves the file in `~/.claude/output-styles` and restarts Claude Code, because the terminal reads style files at startup.